# Code review: a Claude Code keybindings file with misplaced actions

A teammate proposed this `~/.claude/keybindings.json` for Claude Code and also asked how to move the effort slider's Enter key elsewhere.

```json
{
  "bindings": [
    {
      "context": "DiffPanel",
      "bindings": { "ctrl+y": "app:toggleDiffPreSession" }
    },
    {
      "context": "AbovePrompt",
      "bindings": { "ctrl+q": "abovePrompt:toggle" }
    },
    {
      "context": "Pane",
      "bindings": { "j": "pane:scrollDown" }
    }
  ]
}
```

**Block 1: wrong context, plus a precondition.** Among the actions for the panel that `/diff` opens in fullscreen rendering, `app:cycleDiffBase` is the only one in `DiffPanel`, a context active while the panel is open. The rest are `Global`, so move this binding there. `app:toggleDiffPreSession` expands or collapses changes from before the session, and it reaches only the earlier panel, which `/diff` opens once `cc-plugin-diff` is disabled in `/plugin`. The same limit covers `app:toggleReplTab` (open or close the panel) and `app:toggleDiffNoiseFilter` (show or hide test and generated files). None of the three has a default key.

**Block 2: change the context to `Chat`.** The band above the prompt is the strip that mods share for buttons, input fields and selects. Its `abovePrompt:toggle` and `abovePrompt:focus` actions apply in `Chat`; the others follow whatever has keyboard focus in the band or a pane.

**Block 3: confirm the target.** As written, this covers a pane drawn by a mod. If the aim is scrolling the band, use an `AbovePrompt` block. That context binds Up, Down, PageUp, PageDown, Home and End to the pane scroll actions, `pane:scrollUp` through `pane:bottom`, and changing one of those keys for the band happens there.

**The Enter question.** It can't be done. `EffortSlider` is the context for the slider that `/effort` opens when given no arguments, and its Enter and Escape keys are not rebindable.